# `scope` and `oauth` in `managedMcpServers` entries

`managedMcpServers` is the Claude Desktop configuration key for managed MCP (Model Context Protocol) servers, and v1.40609.0 (2026-08-27) deprecated several scope and OAuth forms in its entries. `scopes` gives way to `scope`, one space-separated string. `oauth` is written as `true` or an oauth object, not a number or string. `oauth.scopes`, or `oauth.scope` as a list, becomes `oauth.scope` as one string. After October 7, 2026, 12:00 PM Pacific Time, an entry in an old form is rejected and its connector is unavailable until rewritten. A fragment of an entry in the current form:

```json
{
  "oauth": { "scope": "<first-scope> <second-scope>" }
}
```